`--profile` changes how the latest version of the Claude Platform `ant` CLI chooses its API host, as long as no key or token is piped to the command. Requests ignore `ANTHROPIC_BASE_URL` and follow this order:

1. The `--base-url` value, if you pass that flag.
2. The profile's `base_url`.
3. `https://api.anthropic.com`, if the profile has no `base_url`.